**Catching a Claude API key that was committed by mistake**

Developers often commit plaintext Claude API keys to a code repository without meaning to, and other sensitive information can slip in the same way. To find and prevent such exposure, a team should inspect its source control repositories on a recurring basis, as a normal part of how it develops software. Anthropic lists this habit among its API key best practices, where it is called secret scanning.